An exclamation mark at the start of one output line looked like a mild caution to the maintainer of a podcast show-notes generator on Claude Sonnet 5.5, so she skipped it. Then she noticed the script's exit status had counted it.

The script is `prefix_diff.py`, which compares consecutive captured Claude API requests for edits that break preserved thinking (the check that replayed `thinking` blocks still match their conversation). Its `!` chain line, printed as `CHAIN-BREAK`, is a real break and not a warning. It fires when already-sent turns come back with their thinking blocks changed in a way the API rejects, such as a block removed from the middle of the sequence or blocks reordered.

She should find the code that filters or sorts those blocks and make it keep an unbroken run in the original order. Trimming from the front, the back or both is accepted.